**Compose install, setup-issued cert, wrong domain on the first host, no setup token. Commands?**

For a Claude Enterprise MCP tunnel, run these on the first host from the deployment directory, after correcting `TUNNEL_DOMAIN` in `.env`. Remove the domain that setup stored:

```bash
sudo rm data/tunnel-domain
```

Run setup immediately afterward. Without a setup token for the correct tunnel, this is the only setup command you need:

```bash
docker compose run --rm -T setup
```

If setup fails, correct the error and repeat the command. The same two steps apply when only the tunnel ID was wrong, but skip them if just an added host has the bad value. Research preview tunnels in claude.ai require release 3.0.0 or later.